**Why a new Claude Code user already has a marketplace**

A person starting Claude Code in an interactive terminal session for the first time normally has a plugin catalog registered without adding one by hand. Such catalogs, called marketplaces, list plugins and where to fetch them. The automatic step happens at that first interactive terminal start, and a managed policy can block it. The catalog that gets added this way is Anthropic's official marketplace.